**`content` in a Claude API response**

The `content` field of the response returned by the Claude API's `messages.create` function is an array of blocks, not a string. Each block has a `type`. For a basic text reply, the array usually holds just one block, of type `text`. A response can also contain multiple blocks, such as text, tool calls and thinking. In the Anthropic TypeScript SDK, the words of a reply are read from a text block's `text` property:

```typescript
for (const block of response.content) {
  if (block.type === "text") {
    console.log(block.text);
  }
}
```